For a latency study, an esports match-recap service stores the body of each Claude HTTP response alongside the parsed result, from both a synchronous script and an async worker. It gets there through `.with_raw_response`, the `anthropic` Python SDK's access to the underlying response, and 1.x requires three fixes.

Everywhere, sync or async, `.text` becomes the method `.text()` and `.content` becomes `.read()`. In async code, `parse()`, `json()`, `text()` and `read()` must be awaited. Annotations naming `LegacyAPIResponse` are replaced.

```python
# 0.x
body = response.text
raw = response.content

# 1.x, synchronous script
body = response.text()
raw = response.read()

# 1.x, async worker
body = await response.text()
raw = await response.read()
parsed = await response.parse()
```

Running `pyright` or `mypy` with 1.x installed is a good cross-check, because nearly every missed call site shows up as a type error.